**What exact shape reports unusable tool input back to Claude?**

*Python manual loop, after `get_final_message()`, tools set to `eager_input_streaming`.*

You still hold the `tool_use` block, so skip the tool and answer it with an error result that carries the raw text, letting Claude retry:

```json
{
  "type": "tool_result",
  "tool_use_id": "toolu_01...",
  "is_error": true,
  "content": "{\"INVALID_JSON\": \"<the unparseable input you received>\"}"
}
```

Produce `content` with a JSON library, for example `json.dumps({"INVALID_JSON": raw_input})`. String concatenation leaves quotes in the bad input unescaped. The same reply fits a TypeScript manual loop after `finalMessage()` and a raw server-sent-events client of the Claude API. It does not fit when the SDK raised before the block completed (a Python stream error, or either tool runner): no `tool_use_id` exists then, so re-issue the request.